A database-schema agent once lost an hour's output: it requested a final check from a stronger model while nothing was saved, and the session ended during the wait. On one-line fixes, it checks in more often than seems useful.

Both cases are handled in Anthropic's suggested timing block for coding tasks with the advisor tool (Claude API beta, type `advisor_20260301`, header `advisor-tool-2026-03-01`). The developer prepends it to the system prompt of the executor, the model that consults the advisor. For the completion call, it instructs:

```text
BEFORE this call, make your deliverable durable: write the file, save the result, commit the change.
```

Advisor calls take time, and a saved result survives an ended session. Tasks longer than a few steps get at least one call before committing to an approach and one before declaring done. Short reactive tasks need no repeated calls, since most of the value arrives with the first.